**Q: What is the Salesforce plugin in the Claude marketplace, and does it bypass our Salesforce permissions?**

The Salesforce plugin, known as Salesforce Headless 360, is listed as Beta in the Claude marketplace on claude.com. It uses the Salesforce MCP Server. According to the listing, that server lets teams securely access Customer 360 data and Salesforce capabilities without leaving the chat.

On permissions, the listing says the opposite of bypassing: access happens "all while honoring Salesforce security, permissions, and governance." That is the listing's own description of the product, and it applies to a service that is in Beta.